After a reorganization, the Contract review project in claude.ai switches its cost code from `CC-4410` to `CC-5200`. Everything it used before the switch is still reported under `CC-4410`, and later usage counts toward `CC-5200`. Deleting the code altogether would also leave the earlier usage under `CC-4410`. This is how Claude Enterprise reports by project tag, a beta part of the Usage and Cost Analytics API, treat a changed or removed project tag.